Debugging a security analysis issue, assessing performance and accuracy, or trying the Claude Code Security Reviewer on a specific pull request all call for a way to point the reviewer at a chosen PR and study what it finds. Anthropic's GitHub repository anthropics/claude-code-security-review includes a utility for these three purposes, and it works with any GitHub PR. The utility is called the SAST Evaluation Tool, where SAST abbreviates Static Application Security Testing.